`github_installation_id` is a required field on two Claude Compliance API activities from `GET /v1/compliance/activities`: `github_app_installation_linked` and `github_app_installation_unlinked`. It is a number, the GitHub ID of the App installation that was linked or unlinked. Two optional, nullable strings can accompany it. `github_account_login` holds the login of the GitHub organization or user account where the App is installed, and `github_account_type` holds "Organization" or "User", as reported by GitHub.